A session in Claude Managed Agents (beta) is the context within which Claude uses its tools autonomously, and it is a stateful resource. The transcript of a session persists until you delete it. For a developer, this means that removing a transcript takes a deliberate deletion, and the transcript is retained up to that point.